**Q: A session I started through the Claude API doesn't show up when I look for it with `ant`. Was it deleted?**

Probably not. The Claude API returns only the resources that belong to the workspace of the token making the call. A token from an interactive `ant auth login` is bound to one organization and to at most one workspace.

When a session, agent or file appears to be missing, the usual explanation is that your current token is scoped to a different workspace than the one in which the resource was created. See which workspace the `ant` CLI is using:

```sh
ant auth status
```

If it's the wrong one, use a profile that is logged in to the workspace that created the session. With several workspaces, keep one profile for each.